**Are some `ant` resources CLI-only, with no write-up anywhere?**

*I've scripted plenty of vendor CLIs where half the subcommands wrap something undocumented. Before I build on `ant`, Anthropic's command-line tool for the Claude API, I'd like to know whether that happens here and where the detailed request shapes live.*

Every API resource that `ant` exposes is documented in the Claude API reference. That reference is also the place for per-endpoint detail: the parameters an endpoint takes, the fields of its request, and the schema of its response. The CLI entry for creating a message, for example, is at https://platform.claude.com/docs/en/api/cli/messages/create.

For a quick local check, `ant --help` lists the resources, and `--help` on a subcommand lists its flags and parameters.